Code written for Claude Fable 5.1 already avoids prefill, sampling parameters and forced `tool_choice` (which fails with a 400), expects thinking on every request, and handles the `refusal` stop reason. Those same rules apply to its successor, Claude Fable 5.2, whose default effort is likewise `high`. Sizing assumptions transfer too: both models share one tokenizer, a 1M context window, 128K maximum output and a 512-token cache minimum. The successor's ID is `claude-fable-5-2`, and it has separate breaking changes of its own.